**Q: What kinds of writing do the Brand Voice plugin's before/after samples cover?**

The file before-after-examples.md, part of the brand-voice-enforcement skill in Tribe AI's Brand Voice plugin for Claude Cowork, illustrates several content types. They include:

- a cold outreach email
- a follow-up email
- an enterprise proposal executive summary
- a LinkedIn post

All of them are written for a fictional B2B SaaS company, and each appears in a generic version and a version with brand voice enforced. The generic LinkedIn post, for instance, opens with "Excited to announce our new feature!", while the generic proposal summary opens with "We are pleased to submit this proposal for your consideration." The rewrites replace both openings with specific numbers.